Edit the new release's files, not the old ones, and finish the job before the old release stops. An operator setting `migrate.grantTo` for a Kubernetes upgrade of self-hosted Claude Managed Agents would follow that pattern, as would anyone with a database, sign-in, network or Docker Compose setup that needs additional steps. It's the default for upgrade special cases, and it holds unless the instructions for a given case say something else.